A starter rubric for a Claude Managed Agents outcome is a list of concrete criteria meant to be tuned to the job. The harness grades each iteration of a `user.define_outcome` run against it. This Python string, written for a competitor-pricing report, covers file location, sourcing, structure, freshness and completeness, in that order:

```python
STARTER_RUBRIC = """# Report rubric - starter, tune the criteria
- Output is a single `report.md` in /mnt/session/outputs/
- Every claim cites a source URL
- Includes a summary table with one row per competitor
- Prices are current as of the run date and each row says where it was read from
- No placeholder text, TODOs, or empty sections remain
"""
```